Terminal login is a single sign-on option for a self-hosted Claude Managed Agents server. It lets developers authenticate through the organization's OpenID Connect (OIDC) identity provider and then run the `ant` CLI under their own identity. Setup takes four steps, split between two parties. The administrator registers an application in the identity provider and adds that application to the provider's issuer entry in the server's settings file. Each developer then runs the login and points the `ant` CLI at the server.